Not every Python project that calls the Claude API has a pin to edit. The SDK might arrive transitively, pulled in by another package, or the code might be loose scripts with no manifest. Inventing a manifest is unnecessary there; upgrade the code and provide the install command for `anthropic`. A different project may already be on 1.x, in which case the 0.x to 1.x upgrade leaves the version alone and shrinks to a call-site cleanup.